One request goes out to the Claude API, and the response reflects a series of web searches that the application never orchestrated. Claude ran a search, read what came back, judged whether more was needed and continued, all on Anthropic's infrastructure. Code executions can repeat the same way, bounded by an iteration cap. This behavior is the server-side loop that belongs to server-executed tools such as `web_search` and `code_execution`.